On Monday morning a data analyst finds that the weekly call-volume report is full of blanks. The only recent change was that engineering moved to newer phone endpoints and events on Friday.

The Zoom plugin's Zoom Phone preflight runbook has a matching line in its fast decision tree: "Data pipeline breaks after endpoint/event upgrade -> missing v2/v3 field mapping." The timing is the clue, since the entry applies to a break that follows an upgrade of endpoints or events.

Field mapping translates between payload shapes, and the runbook's migration posture step asks for it directly: a field-mapping adapter should exist for old and new payload shapes, and webhook consumers should be ready for `call_element` event names and fields. The analyst asks engineering whether v2/v3 field mapping was added with the upgrade and whether the consumers handle those names.